**Does Claude keep its own log of Inference hooks events, or are our security server's logs the only record?**

Claude keeps one: your organization's Activity Feed. Inference hooks, the Claude Enterprise feature that holds requests for an allow or deny verdict from your AI security server, records four kinds of activity there:

- configuration changes
- denials
- circuit breaker trips (enforcement stopping after sustained server failures)
- requests that proceeded uninspected because no verdict could be obtained

The last kind is recorded only while **Enforce verdicts** is on and **Mode** is **Allow the request**, and trips need the Compliance API enabled. The two logs work together, because every denial record carries identifiers for joining it to the matching record in your own system.